Filtering a Claude response by block type in C# requires an unwrapping step first, because the items in `response.Content` are union wrappers around the concrete objects. A LINQ projection takes each wrapper down to its variant, after which text and thinking separate cleanly. In the Anthropic C# SDK the wrapper is `ContentBlock`, and the property that exposes the variant is `.Value`.

```csharp
// response comes from await client.Messages.Create(...)
var thinking = response.Content.Select(b => b.Value).OfType<ThinkingBlock>();
var texts = response.Content.Select(b => b.Value).OfType<TextBlock>();

foreach (var text in texts)
{
    Console.WriteLine(text.Text);
}
```